**Q: What has to exist on Google Cloud or Azure, model-wise, before Claude Code GitHub Actions can use them?**

Each provider has its own model prerequisite. For Google Cloud's Agent Platform, selected with `use_vertex: "true"` on the `anthropics/claude-code-action` step, you need a project with the Agent Platform API enabled and access to Claude models. For Microsoft Foundry, selected with `use_foundry: "true"`, you need a Foundry resource that has a Claude model deployment. In short, Google Cloud calls for an enabled API plus model access, while Azure calls for a resource plus a deployment. These come in addition to admin access on the repository and permission to create identity resources in the cloud account.